**The `anthropic_rbac_groups` data source in the Anthropic Terraform provider**

The Anthropic Terraform provider manages an Anthropic organization and its Claude Managed Agents resources as code. Its only official source address is `anthropics/anthropic`. The provider is in public beta, and Anthropic warns that breaking changes may require updates to a configuration as development continues.

In Terraform, a data source reads information into a configuration. One of the provider's data sources is `anthropic_rbac_groups`, which returns RBAC (role-based access control) Groups. The results arrive in a single read-only attribute named `items`, which is a list of nested attribute sets.

The input side of the schema is small. There is one optional argument, `max_items`, a Number that sets the maximum number of items to fetch. When `max_items` is left unset, or when it is set to 0, the data source fetches all items.

Each entry in `items` carries six attributes, all of them read-only:

- `id`
- `name`
- `role_ids`
- `source_type`
- `created_at`
- `updated_at`

The last two record time. `created_at` holds the moment when the RBAC Group was created, and `updated_at` holds the moment when it was last updated. Both have the type String, and both are written as RFC 3339 timestamps.

Taken as a whole, the schema of `anthropic_rbac_groups` has one value that a configuration can set, `max_items`. Everything else, meaning `items` and the six attributes inside each entry, is output.